Setup for reading Claude Academy course records in a Claude Enterprise organization (HIPAA readiness not enabled) begins with a request to your primary owner. Ask them to go to claude.ai and create an Enterprise Admin API key carrying the `read:academy` scope. Anyone in possession of that key can see members' email addresses along with their course records, which is why it belongs in a secrets manager. Then, if your code goes through a client SDK or the `ant` CLI, install the latest release before calling the Admin API's enrollments endpoint.